Carla, who manages accounts at a state labor department, finds the same inspector listed twice in Claude for Government: once as `j.ortiz@example.gov`, the address he signs in with, and once as `jorge.ortiz@example.gov`, the one the directory sent.

The mismatch comes from SCIM provisioning, in which the identity provider pushes users to Claude for Government. A new directory entry whose address differs from the person's sign-in address creates a second account once a provisioning rule places it in an organization. The consequence goes beyond clutter: a deactivation in the directory doesn't reach the account the person actually uses.

To prevent this, Carla has the identity provider send, as the primary SCIM email, the address that each person signs in with.